**Versions and the served version in the Claude API's Plugins resource**

A Plugin in the Claude API's organization Plugins resource holds a series of versions, and one of them, the served version, is what members of the organization receive. The series starts with Create Plugin, `POST /v1/organizations/plugins`. That call takes an upload of files and produces an organization-owned Plugin together with its first version.

Each later release goes through Create Plugin Version, `POST /v1/organizations/plugins/{plugin_id}/versions`, which also works by uploading the version's files and applies to organization-owned Plugins. The new version becomes the one served to members unless the Plugin's served version has been pinned.

Pinning is an effect of Update Plugin, `POST /v1/organizations/plugins/{plugin_id}`. This endpoint changes which stored version of an organization-owned Plugin members are served, with rolling back to an earlier version as one example of its use. From then on, uploads through the API are still stored, but they stop changing what is served. Pinning cannot currently be undone, whether through the API or in claude.ai.

Two read endpoints expose the history. List Plugin Versions, `GET /v1/organizations/plugins/{plugin_id}/versions`, returns a Plugin's versions with the newest first. Get Plugin Version, `GET /v1/organizations/plugins/{plugin_id}/versions/{version}`, returns a single version, either one identified by its ID or the Plugin's newest. On a pinned Plugin, the newest version and the served version can differ, because a version uploaded through the API after the pin joins the stored versions without replacing the one that members get.